A client-side state machine that allows only "created, then running" will reject a legitimate sequence in Claude Managed Agents (beta). Some dynamic workflow runs are paused from the outset, before they have been reported as executing. Such a run might be reported with `workflow_run.status_idle` as its opening status, rather than `workflow_run.status_running`. The transition table should let a run go directly from `workflow_run.created` to `idle` and keep tracking it by `workflow_run_id` from there.